A separate user message, sent once the turn completes, is the place for additional input during a mixed tool exchange in the Claude API. A mixed turn is one in which Claude calls a server tool that Anthropic runs, such as `web_fetch`, and a client tool that your code runs. The message that continues such a turn must contain `tool_result` blocks and nothing else, so new instructions cannot ride along with it.